**Do I have to write my own skill before Claude can build me a PowerPoint deck or an Excel sheet?**

You don't need to. The Claude apps offer Anthropic skills, which are pre-built skills for creating Excel, Word, PowerPoint, and PDF documents. They activate automatically when they're relevant, so you can just describe the deck or spreadsheet you want.

Skills run in Claude's code sandbox, so **Code execution and file creation** has to be on. On Free, Pro, Max, and Ultra plans, find it under **Settings > Capabilities**, where it may be called **Create and edit files**. On Team and Enterprise plans, **Cloud code execution and file creation** and the switch for plugins and skills must be on for your organization.